**Why a product should confirm links and unlinks itself**

After a customer approves an app, the product should be what tells them the link is in place, and the same holds whenever the app disconnects a customer. Counting on Anthropic's messages for either would leave some customers uninformed: certain organizations get no emails, and for the rest neither sending nor delivery is promised. The advice applies to every app built on Linked billing, in beta on Claude Platform, where customers' Claude organizations pay for the app's usage.